Nokuthula Das runs platform engineering at a logistics firm. One of her team's lead agents hands work to other agents, and she wants a list of the helpers it may start and which version of each it would get.

If her agents are Claude Managed Agents, the Anthropic Terraform provider (public beta) can read this through the `anthropic_beta_agents` data source. Each returned item has a `multiagent` attribute holding orchestration configuration, which is null when the agent is single-threaded. Inside it, `items.multiagent.coordinator` has exactly one read-only attribute, `agents`. It is an Attributes List of the agents the coordinator may spawn as session threads, each resolved to a specific version.

```hcl
data "anthropic_beta_agents" "all" {}

output "coordinators" {
  value = [for a in data.anthropic_beta_agents.all.items :
    a.multiagent.coordinator if a.multiagent != null]
}
```

The `if` clause skips single-threaded agents.